From JavaScript to native code is the direction that one named event takes in the observed Zoom Virtual Agent Android samples: the JavaScript side emits it, and the native layer consumes it. That event is `support_handoff`. The observation is made by the Android reference map, a file in the virtual-agent skill of the partner-built Zoom plugin for Claude, and it describes what was seen in the samples.